**Annotated reference: the fields of a Claude federation rule for an AWS IAM role**

In Workload Identity Federation (WIF), a federation rule tells the Claude API which identity tokens map to an Anthropic service account. The rule below is for tokens that an AWS workload obtains from the STS `GetWebIdentityToken` API.

```json
{
  "name": "prod-inference",
  "issuer_id": "fdis_...",
  "match": {
    "subject_prefix": "arn:aws:iam::123456789012:role/inference-worker",
    "audience": "https://api.anthropic.com"
  },
  "target": { "type": "service_account", "service_account_id": "svac_..." },
  "workspace_id": "wrkspc_...",
  "oauth_scope": "workspace:developer",
  "token_lifetime_seconds": 600
}
```

- `issuer_id` points to the federation issuer registered for the AWS account.
- `match.subject_prefix` is compared with the token's `sub` claim. STS puts the calling role's ARN there, shaped as `arn:aws:iam::<account>:role/<role-name>`.
- `match.audience` is the audience that the workload passes to `GetWebIdentityToken`, here `https://api.anthropic.com`.
- `target` names the service account that matching workloads map to.
- `workspace_id` names the workspace, `oauth_scope` is set to `workspace:developer`, and `token_lifetime_seconds` is set to 600.

The field that needs the most care is `subject_prefix`. Give it the exact role ARN, as in the example, and keep the rule as narrow as the workload permits. A wider value such as `arn:aws:iam::123456789012:role/*` is appropriate only when several IAM roles are meant to share one Anthropic service account.

Two routes accept these values. One is the wizard in the Claude Console: open `platform.claude.com/keys/workload-identity`, click **Connect workload**, and select the **AWS** tile. Besides the rule, the wizard registers the issuer and creates the service account. The other route is to send the same values to the Admin API.